**Check my plan: copy the key, restart the old stack, done?**

*Rolling back self-hosted Claude Managed Agents on Docker Compose. I added an encryption key during the upgrade, and the old release now logs `no encryption key is configured`.*

Your plan skips the middle steps. A server with a key can't use unencrypted secrets, so any that remain must be encrypted with `reseal` first:

1. Copy the `CMA_STORE__CREDENTIALS_ENCRYPTION_KEY` line from the new `.env` to the old one.
2. Run `docker compose down` in the old Compose directory.
3. From the new Compose directory, run:

   ```bash
   docker compose up --build -d cma-server
   docker compose exec cma-server sh -ec '
     case "$(uname -m)" in x86_64) plat=linux_amd64 ;; aarch64) plat=linux_arm64 ;; esac
     exec "/opt/cma-server/bin/$plat/cma-server" reseal -config /etc/cma-server/config.yaml'
   ```

4. Redeploy the old release.